A warehouse inventory assistant has one alarm for trouble with the company's own encryption key: a notification from Anthropic. After restoring a disabled key, the team leaves the incident open all afternoon, waiting for an all-clear message.

The encryption key events of organization webhooks (beta, Claude API) shouldn't be the only signal. The team should add alerts on the three Messages API errors for customer-managed encryption keys: `cmek_key_disabled`, `cmek_key_network_blocked` and `cmek_key_unreachable`. It should also catch up on missed events at a regular interval.

The all-clear, `external_key.recovered`, might never arrive. After a fix, the team repeats its checks. It calls `POST /v1/organizations/external_keys/{external_key_id}/validate`, lists workspaces with `include_default=true`, and sends a Messages API request in each workspace whose `external_key_id` matches the key. An error can linger a few minutes after the fix.